Version two of a school-report comment assistant adds overnight processing, so existing schools are asked to approve again, this time with unattended renewal. The developer hopes to keep each school's old credentials as a fallback.

Claude Platform OAuth (beta, so this can change) doesn't leave them usable. The schools first approved `billing:attribution` and now approve `billing:attribution offline_access`. When a customer approves a new authorization request with different scopes for the same user profile, the record that represents that customer, and the app exchanges the code, the new connection replaces the earlier one. The earlier tokens are revoked, including the access token in use. The app should overwrite its stored tokens and `connection_id` with the values from the new exchange.

Unlinking has the same effect. Whether the customer or the app unlinks, the `billing:attribution` connection's tokens are revoked, the current access token included.